**Q: Platform team here. We need to tag "transient" Claude API failures in four languages. Which classes count?**

Three categories are retryable: 429 rate limits, status 500 or higher, and network failures. The Anthropic SDKs name them as follows:

| SDK | 429 | >=500 | Network |
|---|---|---|---|
| Python, TypeScript, Ruby | `RateLimitError` | `InternalServerError` | `APIConnectionError` |
| Java | `RateLimitException` | `InternalServerException` | `AnthropicIoException` |
| PHP | `RateLimitException` | `InternalServerException` | `APIConnectionException` |
| C# | `AnthropicRateLimitException` | `Anthropic5xxException` | `AnthropicIOException` |

Watch the capitalization of the network class: Java writes `Io` and C# writes `IO`. A 429 that comes from a monthly spend cap is not retryable, so the rate-limit class alone doesn't prove that a failure is transient. The SDKs already retry 429 and 5xx responses automatically, and `max_retries` customizes that behavior.